**Q: We've run Zoom Phone reporting on the old call logs for a long time, and we also script admin settings. I assume the Zoom plugin's phone skill covers both the migration and the admin work?**

It does. Among the high-level scenarios in `build-zoom-phone-integration`, the Zoom Phone reference skill in the partner-built Zoom plugin in Anthropic's knowledge-work-plugins repository, is call analytics migration from legacy call logs to call history/call elements. A separate scenario covers admin automation of call-handling settings for users, auto-receptionists and call queues. The skill's quick links include `references/deprecations-and-migrations.md` and `references/call-handling-patterns.md`, and it refers readers to `scenarios/high-level-scenarios.md` for details on all of its scenarios.